How large is `CLAUDE.md` when measured in tokens for `claude-opus-5-6`? A Python script can ask the Claude API directly. It opens the file, sends the text as a user message, and takes the `input_tokens` attribute from the returned object. The Anthropic Python SDK method behind this is `client.messages.count_tokens`, and the model ID should be the one planned for inference.

```python
from anthropic import Anthropic

client = Anthropic()
result = client.messages.count_tokens(model="claude-opus-5-6", messages=[{"role": "user", "content": open("CLAUDE.md").read()}])
size = result.input_tokens
```